For a week-long trade show, a developer is running a backend that answers visitors' product questions with Claude. Several contractors will touch the server, and she keeps a calendar reminder to kill the credential afterward. She wants limits that don't depend on her memory.

Claude Platform has two controls that reduce what a leaked Developer API key can do.

Key expiration limits time. She picks it when creating the key in the Claude Console, and it can't be changed later. The presets are 3 hours, 1 day, 7 days and 30 days, and a custom date and time is also possible. An organization's maximum expiration policy, if set, caps these choices. After expiry, requests get a 401 `authentication_error`.

IP allowlisting limits place. Turning it on restricts where a leaked key works. This feature is in beta.